Bash, text editor, memory and computer use are examples of Anthropic-schema client tools on the Claude Messages API, and none of their calls can be async. An async call is one that the application first answers with a `tool_result` whose `status` is `"running"`, so that Claude continues while the work finishes. An agent that sends its slow commands through such a tool therefore can't use async tools for them. The fix is to define a custom tool for those commands, for instance `run_tests` for a test suite, on Claude Opus 4.8 or a newer model.